A knitting-pattern assistant fetches long patterns through a tool and caches them so follow-up questions reuse the content. One helper function marks the final block of each tool result for caching, and a planned refactor would mark the first block instead. The developer wants to know if that is safe.

It wasn't, under the rule that took effect on May 1, 2025. From that date, cache control for `tool_result` and `document.source` had to be specified directly in the parent `content` block. The existing helper kept working through backward compatibility: when the API detected cache control on the last block in `tool_result.content` or `document.source.content`, it automatically applied it to the parent block. Cache control on any other block within those arrays resulted in a validation error. The correct refactor moved the marker up to the parent block.